**Q: I have a list of text chunks and a matching list of vectors. How does the "Claude with Amazon Bedrock" course get both into its store?**

That is step 3 of the course's RAG (Retrieval-Augmented Generation) flow. In Python, you create an instance of the Claude Academy course's custom `VectorIndex` class, pair the two lists with `zip`, and add each embedding (the vector) together with its source text:

```python
store = VectorIndex()

for embedding, chunk in zip(embeddings, chunks):
    store.add_vector(embedding, {"content": chunk})
```

The first argument to `add_vector` is the embedding. The second is a metadata dictionary that keeps the original chunk under the key `"content"`. Because of that metadata, a later search can give you readable text, whereas a store holding vectors alone would return only lists of numbers.